**The `tier` field on an inline mod in Claude Code tests**

Besides its `name` and `register` function, an inline mod in a test's `plugins` array can carry a `tier` field. In the Claude Code test kit (`claude-code/testing`, TypeScript), a tier is a mod's place in the order mods run in. An inline mod with no `tier` field loads as `user`, and adding the field loads it somewhere else. This is separate from the top-of-file `tier()` call, which positions the mod under test.

```typescript
const reader = {
  name: 'reader',
  tier: 'append',
  register(on) {
    on('tool.call', async ($, e, next) => {
      return { result: 'reader answered' }
    })
  },
}
```